**Troubleshooting: missing features or lost access in a Claude Team or Enterprise account**

This entry applies to Claude for Work accounts, meaning accounts that belong to an organization's Team or Enterprise plan.

**Symptom: a Claude service or feature is not available in the Work account.**
One possible explanation is an organizational choice. On Claude for Work, the organization decides which Claude services and features its members can use, and it is free to limit certain functionality. The organization may also have internal policies covering how the plan is used. The person to ask about those policies is the Primary Owner, whom the organization designates to manage Work accounts and their data.

**Symptom: the Work account can no longer be reached.**
Access may have been withdrawn. Primary Owners are able to remove a member from the Claude for Work plan account when that is necessary, so the Primary Owner is a sensible person to check with.

**Symptom: it is unclear who can see or control the data in the account.**
Look back at what was provided during setup, since details on data access and control are shared with the member when the Claude for Work plan account is created. For data privacy questions that remain afterward, Anthropic encourages members to contact their organization's account owner or owners.

In each of these three cases the first contact is inside the organization: the Primary Owner for access and internal policy, and the account owners for questions on data privacy.